**Our team doesn't call Anthropic's API directly. Which sign-in options does Claude Code Action accept?**

Claude Code Action, Anthropic's Claude Code action for GitHub pull requests and issues, supports several authentication methods. One is the Anthropic direct API, which you can use either with an API key or with workload identity federation. The other three go through cloud providers: Amazon Bedrock, Google Vertex AI, and Microsoft Foundry. A team that works through one of those three providers can authenticate that way, and a team on the direct API can choose between a key and workload identity federation.